A food bank keeps a spreadsheet of the outside systems that Claude reaches, with a column titled "Can Claude change data here?" To save time, a volunteer developer filled it from a true-or-false flag on each login, writing "no" wherever the flag was true.

The flag was `read_only` on a Bundle credential, returned by the Claude Tag API (beta, Claude Enterprise organizations only), and it answers a different question. `read_only` tells a developer what the API can change: when it is `true`, the API reads the credential but returns `400` with `credential_read_only` on an update or delete, and people manage it in claude.ai. It doesn't describe what Claude can do.

The developer renames the column "Managed in claude.ai only." Where Claude should have less access, the food bank limits the secret at the service itself.